Say an administrator wants Claude Code to load, of the MCP servers users add, just the one named `github`, with no way to extend the allowlist from user, project or local settings. Adding other servers remains possible for users, yet any that fail to match the managed list won't load. The configuration in `managed-settings.json` lists the name under `allowedMcpServers` and turns on `allowManagedMcpServersOnly`:

```json
{
  "allowManagedMcpServersOnly": true,
  "allowedMcpServers": [
    { "serverName": "github" }
  ]
}
```